**When a search result is too long, the mcp-builder SDK v2 example just chops the text at 25,000 characters, doesn't it?**

No, it returns fewer users. The search tool in the MCP TypeScript SDK v2 example of Anthropic's mcp-builder skill sets `CHARACTER_LIMIT = 25_000`. While more than one user remains and the text is too long, it halves the list and renders again, so `next_offset` points at the first user left out. Here `render` builds the page and its text:

```typescript
while (users.length > 1 && result.text.length > CHARACTER_LIMIT) {
  users = users.slice(0, Math.ceil(users.length / 2));
  result = render(users);
}
```

In JSON mode the tool returns the page as `structuredContent` along with its JSON text. In Markdown mode it returns text only, and when nothing matches, that text suggests trying a shorter or different query.